**Q: Does `disableNonessentialServices` stop Code sessions from talking to our GitHub, GitLab, and Gerrit hosts?**

Only partly. In Claude Desktop on third-party (3P), setting `disableNonessentialServices` to `true` means the app doesn't read the status of GitLab merge requests or Gerrit changes for Code sessions.

GitHub pull requests are outside the setting's reach. To find the pull request that belongs to a session, the app still looks up the name of the session's branch on the repository's GitHub host, using the user's own GitHub sign-in. That lookup also happens before the branch has been pushed, so the GitHub host can receive a branch name that so far exists only locally.